**Q: Claude Haiku 5.5 is cheap enough that I ignore cache misses. Am I overlooking something on huge prompts?**

The amounts were small in Anthropic's October 2026 test, but a miss cost about ten times a hit or more. On a cached Messages API conversation of about 101,000 tokens with the 5-minute cache, the prompt side of one Claude Haiku 5.5 request cost $0.005 when it read the cache. A top-level effort change raised that to $0.052, and a system prompt edit to $0.063. These requests were over 100,000 prompt tokens, so the model's long context prices applied. A system prompt edit can also get a 400 error on the Claude API if the request sends an earlier thinking block back.